**I've stayed on Claude Fable 5.1 because I figure the newer version is more expensive to run. Is that right?**

Not on Anthropic's internal defect-search benchmark. With each model running alone, Claude Fable 5.2 both outscored Claude Fable 5.1 and cost less at every effort level compared:

| Effort | Fable 5.2 score gain | Cost reduction |
| --- | --- | --- |
| `low` | 3.6 points | 32% |
| `medium` | 3.8 points | 37% |
| `high` | 6.1 points | 21% |

The biggest score improvement came at `high`, and the biggest saving at `medium`. These figures describe one benchmark at the list prices in effect when it was run, so test the upgrade on your own tasks before switching.